OpenAlex is a plugin listed in the Claude marketplace. It lets Claude search OpenAlex, which the plugin's listing describes as "the free and open index of the world's scholarly research." The plugin comes with skills that teach Claude three kinds of work with that index: finding literature on a topic, checking reference lists, and mapping who works on a field.